A newly hired security analyst sees a label on an email and wants to know how it got there. Anthropic's case study on Doppel describes the funnel that every email passes through on Doppel's platform. Fast machine learning models screen the message first. Suspicious messages then get deeper analysis from a small LLM, which looks at the content, the sender's behavior and authentication, links and attachments, and attacker infrastructure mapped in Doppel's Threat Graph. Each email receives one of four verdicts, malicious, spam, graymail or benign, along with a plain-language explanation. If the email is malicious, Doppel traces the sender domains and links to their source. Where authorized, Doppel can request takedowns of related infrastructure.